**Subscribe** and **Manage on Console** are the two buttons used in the first setup step of Claude Models on Google Cloud (Anthropic managed), the Claude API run by Anthropic and reached through a Google Cloud project. Find the product's listing in Google Cloud Marketplace, click **Subscribe**, and complete the purchase flow. Back on the listing, **Manage on Console** opens the Claude page in the Google Cloud console. For later visits, go to https://console.cloud.google.com/agent-platform/claude-platform, pick your project, and then choose **Anthropic managed**.